A permission policy that has fallen back to `always_allow` after a mid-session edit points to an incomplete update in the Claude Managed Agents beta. Nothing is merged with the earlier configuration, so a toolset resent without its `default_config` and `configs`, or a custom tool resent without its `permission_policy`, loses those settings, and disabled web tools are switched on again. The cause is the full-replacement rule of `sessions.update()`, which applies to both the `tools` array and the `mcp_servers` array.